AWS CloudTrail is where you see who reaches your Amazon S3 bucket and your customer-managed key when you use Enterprise Frontier Safeguards (EFS, in beta) on Claude Platform on AWS. The logs are your own. For the bucket, you review `AssumeRole` calls into the IAM roles your setup created, and for the key, you review `Encrypt` or `Decrypt` calls. If you find a caller other than the expected ones, contact your Anthropic account team.